**Q: I'm skeptical of having one agent grade another. In Claude Managed Agents, couldn't the agent doing the work just argue its way to a pass?**

With Outcomes, a feature of the Managed Agents beta, the grader is independent of the writer. The platform provisions the grader in its own context window, so the writer agent, the one producing the artifact, can't talk it into anything. The grader can't see the writer's reasoning and doesn't know what shortcuts were taken.

After each writer turn, the grader rereads the artifact against the rubric you wrote, then passes it or returns a per-criterion list of gaps. Independence doesn't replace a good rubric, though. The rubric still has to make the grader produce evidence, or the grader approves whatever it is shown.